Because a scheduled deployment in Claude Managed Agents (beta header `managed-agents-2026-04-01`) holds on to its agent version, correcting the agent and unpausing is not enough after an archived subagent has paused the cron job. The deployment would still use the older version. Between removing or replacing the subagent in an agent update and unpausing, the deployment itself has to be moved to the latest version. The way to do that is a deployment update that sends the unchanged agent ID in the `agent` field.